"Claude Code for Semiconductor Teams," Anthropic's on-demand webinar with its Applied AI team, includes an integration topic and a capabilities topic among its learning points. The first is how to integrate Claude Code into an existing engineering environment using MCP (Model Context Protocol) servers. The second is where Claude's capabilities stand for semiconductor use cases, together with what is on the roadmap.